Halfway through a product launch, a designer moves to another team. Kenji, the marketing lead, wants the launch workspace in Claude to list only the people still working on it.

He can remove the designer from the private project himself if he has "Can edit" permission, the level that allows updating member settings. For a classic project on a Claude Team or Enterprise plan, the steps are:

1. Open the project's "Share" menu.
2. Click the role to the right of the member's name.
3. Select "Remove access."

After removal, the designer can no longer access the project or its content. Any project member with "Can edit" can do this, so Kenji could also ask a fellow editor. Someone with only "Can view" can see and chat in the project but cannot edit it.